**Briefing: Zoom Events scopes that differ from their endpoint names**

Several Zoom Events OAuth scopes cannot be worked out from the name of the endpoint. The cases below come from the granular scopes reference in the partner-built Zoom plugin for Claude, in Anthropic's knowledge-work-plugins GitHub repository. That reference lists the scopes for each Zoom API endpoint, and every scope below also appears with an `:admin` suffix.

**A spelling to note.** Updating registration questions uses `zoom_events:update:registraion_question`, which the plugin's reference spells "registraion". Listing them uses `zoom_events:read:list_registration_questions`, spelled in full. Both scopes apply whether the questions belong to an event or to a ticket type.

**One scope for three uploads.** Initiating and completing the multipart file upload, uploading events multipart files, and uploading an events file all use `zoom_events:write:file_upload`.

**A report named after session surveys.** The event survey report takes `zoom_events:read:list_session_surveys`. Two other reports match their names closely: chat transcripts use `zoom_events:read:chat_transcripts`, and the custom report uses `zoom_events:read:custom_report`.

**Creation under an update scope.** The "create or update" endpoints for session polls and session interpreters use `zoom_events:update:session_poll` and `zoom_events:update:session_interpreter`. The matching list endpoints use plural resources, `zoom_events:read:list_session_polls` and `zoom_events:read:list_session_interpreters`.

**A short scope for a long endpoint name.** "Get ticket session join token by Event ID and Session ID" sits in the Sessions group and is listed with `zoom_events:read:session_token` and `zoom_events:read:session_token:admin`.